**Q: Does the Compliance API show when an organization export was actually downloaded, or only when it finished? And is data residency part of that group?**

It shows the download too. The Claude Compliance API follows an organization data export through three activity types: `org_data_export_started`, `org_data_export_completed` and `org_data_export_accessed`. The last one records that the export file was accessed or downloaded via a signed URL:

```
GET /v1/compliance/activities?activity_types[]=org_data_export_accessed
```

Data residency shares the `org_data_` prefix but concerns something else. `org_data_residency_updated` records that the organization's inference data residency settings were updated.